Tomás is writing a Python tool for his company's HR team. He has `handbook.pdf` on disk and wants to hand it to Anthropic one time, then refer to it in later calls to Claude without sending it again.

The Files API, the part of the Claude API that stores files, handles this. In the Anthropic Python SDK he calls `client.files.upload()` and passes a tuple of three things: the file's name, the open file object and the format.

```python
import anthropic

client = anthropic.Anthropic()

with open("handbook.pdf", "rb") as f:
    uploaded = client.files.upload(
        file=("handbook.pdf", f, "application/pdf"),  # name, file, format
    )

file_id = uploaded.id
```

Anthropic stores the PDF, and the result's `id` attribute holds the file ID, the short identifier that stands in for the handbook. Tomás keeps that ID on his server for later requests.